**Q: Suppose our endpoint never answers at all, say an expired cert or a DNS outage. Are Claude API spans retried then, or only on HTTP errors?**

Both of those cases are retried. Besides `408`, `429` and `5xx` responses, the Claude API retries an OpenTelemetry span delivery after any of these:

- a timeout
- a connection failure
- a TLS failure
- a DNS failure
- an invalid address

The retry doesn't happen on the spot. The API tries again later, and only a limited number of times, so a long outage can still cost you spans. That list is complete: any other failure gets no retry. Also watch the duration, since a destination whose deliveries all fail for 24 hours is disabled by the API.